**Estimating the price of a backup attempt**

To gauge what duplicate attempts will cost, look at recorded Claude API tasks and find the proportion still unfinished at the proposed cutoff. Each of those would pay for a second run, somewhat less if the application cancels whichever attempt is losing. A higher proportion means a higher added cost. This is the cost model of hedged requests, in which a second attempt starts at a deadline and the first finisher is kept.